After editing the `autoMode` block in your Claude Code settings, you can check the result: your values for the lists you set, and defaults for the rest, across `environment`, `allow`, `soft_deny` and `hard_deny`. These lists guide the classifier that reviews tool calls in auto mode. They are printed as a single JSON object of prose-string rules, just as `claude auto-mode defaults` prints the built-in ones, by running:

```bash
claude auto-mode config
```